Pausing a migration costs nothing when its work queues are derived from the files on disk, and picking it up again only takes invoking the phase once more. The Claude Code Migration Kit builds its sign-off gates on this property. Each phase finishes, hands back evidence and exits; starting the following phase is itself the human's approval. The phases run as parallel subagents that halt at the gate, a Task/Agent fan-out in stock Claude Code, which is what the kit's prompts intend by the phrase "use a workflow."